Members of a climbing gym ask its chatbot how busy each location is. The developer has an occupancy function ready and is writing `typeof` checks by hand for whatever arguments Claude sends.

The TypeScript SDK's beta helper `betaZodTool`, imported from `@anthropic-ai/sdk/helpers/beta/zod`, removes that work. Describe the arguments as a Zod object in `inputSchema`. The async `run` function gets input that has passed validation, and what it returns becomes the tool result.

```typescript
import Anthropic from "@anthropic-ai/sdk";
import { betaZodTool } from "@anthropic-ai/sdk/helpers/beta/zod";
import { z } from "zod";

const client = new Anthropic();

const getOccupancy = betaZodTool({
  name: "get_occupancy",
  description: "Get current occupancy for a gym location",
  inputSchema: z.object({
    location: z.string().describe("City and state, e.g., San Francisco, CA"),
  }),
  run: async ({ location }) => `${location} is 40% full`,
});

const runner = client.beta.messages.toolRunner({
  model: "claude-opus-5-6",
  max_tokens: 64000,
  tools: [getOccupancy],
  messages: [{ role: "user", content: "Is Denver busy now?" }],
});
```

A JSON-Schema tool made with `betaTool()` gets no runtime validation, so its `run` must check the input itself.